**Live artifact sharing in Cowork and organization policy**

Live artifact sharing in Cowork was changed in Claude Desktop v1.44121.1, dated 2026-09-02, to follow the organization's Artifacts setting and its sharing policies. After the change, members no longer saw sharing options that their organization had turned off. Artifacts that had already been shared kept two actions: Copy link and Unshare.